Shipping and payment troubleshooting for both Checkout Blocks and classic checkout is one of the areas handled by a set of ten WordPress ecommerce skills. The same ten skills address coupon profitability, product variations and conversion rate optimization, abbreviated CRO. All ten belong to a single Claude marketplace plugin for WooCommerce stores, named WooCommerce Sales & CRO - Automations.app.